**The `claude` command with Microsoft Foundry**

`claude`, run from your project directory, starts Claude Code on Microsoft Foundry once the environment variables are set. Claude Code reads `CLAUDE_CODE_USE_FOUNDRY` and the other Microsoft Foundry variables from the environment. The connection to your Azure resource is made on the first prompt. With credentials already configured, and `{resource}` replaced by your resource name, a Bash or Zsh session looks like this:

```bash
export CLAUDE_CODE_USE_FOUNDRY=1
export ANTHROPIC_FOUNDRY_RESOURCE={resource}
claude
```